OpenLens is a listing in the Claude plugin marketplace, found at claude.com/marketplace/plugins/openlens. Its job, as the listing describes it, is to measure how a brand appears in AI-generated answers. The page carries the tagline "Track your brand's visibility across every major AI platform." and offers an "Add to Claude" link for connecting the plugin.